A statement that is technically true but lacks context is labeled MISLEADING by the claude-agent-sdk-demos research agent, while one that available sources cannot confirm is labeled UNVERIFIABLE. Strong supporting evidence earns TRUE, strong contradicting evidence earns FALSE, and a mix of correct and incorrect aspects earns PARTIALLY TRUE. These five ratings are applied component by component in the "Verification Assessment" step of the `/fact-check` command.